An interface that shows Claude's reasoning live can't assume the text will appear while Claude is still thinking. With the Claude API's thinking `display` set to `"summarized"`, the model determines whether the summary streams along the way or shows up after the reasoning finishes. Four models also vary the depth within a summary: on Claude Haiku 4.5, Claude Opus 4.5, Claude Sonnet 4.6 and Claude Opus 4.6, the first few lines carry more detail than the remainder.